Dmitri has a list of channel identifiers copied out of Slack itself. He compares them against the channels that Terraform says a Bundle is attached to, and not one of them matches.

He is comparing two different kinds of identifier. In the Anthropic Terraform provider's `anthropic_beta_claude_tag_bundle_targets` data source (public beta), each item's `slack_channel_id` identifies the Slack channel the Bundle is attached to, and it starts with `slch_`. That value is the channel object's `id`. It is not Slack's `channel_id`, which is what Dmitri copied.

To get matches, he has to compare `slack_channel_id` against channel object `id` values, the ones with the `slch_` prefix. Checking for that prefix is a quick way to confirm which kind of identifier a given value is.